**Start, Build, and Scale tiers: fast mode rate limits for Claude Opus 5.5**

Start, Build, and Scale are usage tiers for Anthropic API accounts. When fast mode for Claude Opus 5.5 left research preview, each of the three tiers got a default fast mode rate limit for that model. Anthropic announced these defaults in the same changelog entry that removed the need to request access to fast mode on Opus 5.5 and brought the feature to Claude in Microsoft Foundry.